**Q: If the winning design wins by a mile, can the memo from the trade-study-report skill skip the risk section?**

No. The trade-study-report skill in Claude for Manufacturing treats residual risks as mandatory, on the grounds that "Every design has open risk, including the winner." Residual risks are what the recommended option still carries even after winning. The skill's concern is how silence gets interpreted: a memo that recommends an option and lists no risks reads as though the analysis found none, which is a stronger claim than any real trade study supports. The skill has unresolved items named even when none of them changes the recommendation, so a clear win does not remove the section.